**Replies that land all at once**

Wei's travel-planning chat runs on Claude Managed Agents (beta). The agent's answers appear as finished blocks, so he fakes a typing effect by revealing them letter by letter. He also searched the session's event history for partial text and found none.

Live previews exist, but they are opt-in. The `event_start` and `event_delta` events, which preview an event while it is being produced, are sent only on stream connections that ask for them with the `event_deltas[]` query parameter:

```bash
curl -g "https://api.anthropic.com/v1/sessions/$SESSION_ID/events/stream?event_deltas[]=agent.message" \
    -H 'anthropic-version: 2026-10-21' \
    -H 'anthropic-beta: managed-agents-2026-04-01' \
    -H "Authorization: Bearer $ANTHROPIC_API_KEY"
```

The parameter accepts `agent.message` and `agent.thinking` and may be repeated; only the requested types are previewed. These preview events never appear in event history, so Wei has to read them from the open stream.